The methods `client.beta.dreams.cancel` and `client.beta.dreams.archive` in the Python SDK act on different dream states. A dream is a research-preview Claude Managed Agents job that reorganizes a memory store using past sessions. Cancel acts on a `pending` or `running` dream and returns 400 for a `completed` or `failed` one. Archive acts on a `completed`, `failed` or `canceled` dream and returns 400 for a `pending` or `running` one.

```python
client.beta.dreams.cancel(dream.id)   # pending or running
client.beta.dreams.archive(dream.id)  # completed, failed or canceled
```